**How to prepare GitHub and Sentry for the Sentry autofix quickstart**

The Sentry autofix quickstart in `anthropics/claude-quickstarts` lets a Claude Managed Agents session fix Sentry errors in a GitHub repository. These four steps come before any agent resources are created, in this order.

**1. Create a repository to fix.** To use the bundled `demo-app/`, copy it out of the checkout and push it as its own repository:

```bash
cp -r demo-app ~/sentry-autofix-demo && cd ~/sentry-autofix-demo
git init -b main && git add -A && git commit -m "Checkout service"
gh repo create sentry-autofix-demo --private --source . --push
```

**2. Add a branch ruleset.** Under Settings > Rules > Rulesets > New branch ruleset, target the default branch, turn on "Require a pull request before merging" and "Block force pushes", set enforcement to Active and leave the bypass list empty. The server will not start without this. A classic protection rule is not accepted: it exempts admins unless "Do not allow bypassing the above settings" is ticked, and the token usually belongs to an admin. If your GitHub plan offers no rulesets on private repositories, make the demo repository public.

**3. Issue a fine-grained token** for that one repository. Give Contents and Pull requests read and write access, and leave Workflows at no access so that GitHub rejects any push adding or editing a workflow file. Save it in `.env` as `GITHUB_TOKEN`. CI that runs on every pushed branch will run the agent's branch before review, so keep secrets away from push-triggered workflows.

**4. Set up Sentry.** Create or pick a Node project, put its slug in `.env` as `SENTRY_PROJECT`, and put its DSN in the demo app's environment as `SENTRY_DSN`. Add the GitHub integration to the Sentry organization and add the repository to it; that is what lets "Fixes SHOP-1A" link a pull request to its issue.